Claude Platform is a built-in plugin for Claude Code, added in version 2.1.349, that searches the Claude API docs as you build. It is available on the Pro, Max and Ultra plans and works in interactive terminal sessions. Anyone who does not want it can turn it off from Claude Code's plugin command:

```
/plugin
```